Your organization's default workspace holds its organization webhook endpoints, the URLs registered to receive organization events on the Claude API (beta). If the organization has no default workspace, requests under `/v1/organizations/webhooks` return a `400`. The storage location matters in a second way too: when that workspace uses a customer-managed encryption key, Anthropic encrypts some endpoint values with the key.